**Decision guide: matching your stage to Anthropic's life sciences guide**

Start with the AI Adoption Assessment on Anthropic's Life sciences AI adoption index page. Its nine questions touch on regulatory readiness, data infrastructure, executive commitment and other areas, and they produce an AI adoption score. With the score come insights and next steps for your stage, whether you are building the foundation, running early pilots or ready to scale. Those three stages resemble the first three parts of The Enterprise AI Transformation Guide for Life Sciences, Anthropic's playbook for regulated science, so the stage suggests where to read.

**If you are building the foundation,** turn to "Lay the foundation." It explains how to win executive sponsorship, form cross-functional coalitions and respond directly to scientific skepticism. Here you will also find governance frameworks that your compliance and quality teams can approve before the first user logs in.

**If you are running early pilots,** read "Launch a pilot." It sets out the use cases that work best for pilot programs, among them scientific documentation, literature synthesis and protocol analysis. It also teaches you to set success metrics before going live and to design pilots that create momentum across functions.

**If you are ready to scale,** go to "Scale impact," which is about moving from isolated wins to AI across discovery, clinical and regulatory work. Its topics are structuring centers of excellence with cross-functional representation, building upskilling programs such as hackathons, mentorship or rotations, and governing AI that can scale.